Should the hotel booking team roll back? Their automated reviewer moved to Claude Opus 4.8 on Monday with its old prompts untouched, and on a benchmark of past reservation bugs it now reports a smaller share than before.

That share is called recall, and a rollback would probably aim at the wrong cause. Claude Opus 4.8 is meaningfully better than prior models at finding bugs, and Anthropic's internal evals show it ahead on both recall and precision (the share of reports that are real bugs). When a harness, meaning the prompts and code around the model, was tuned for an earlier model, recall might look lower at first. The likely explanation is the harness, not lost capability.

The team should reread its review prompt for wording such as "be conservative," which Claude Opus 4.8 might follow more faithfully than earlier models did.